A .NET developer who wants to send requests to Claude from C# code, or who wants `IChatClient` integration in a .NET application, has an official library for the job. That library is the Anthropic C# SDK, published on NuGet as the `Anthropic` package and official from version 10 onward. It exists to make the Claude API convenient to reach from C# programs.